Eric Pace, Head of AI at Cox Communications, said in Anthropic's June 25, 2026 Q&A that a lot of what Cox needs in order to adhere to its responsible AI principles comes out of the box with Anthropic. With other options, he said, Cox would have to "go double down on some of that." Pace also reported that the results back this up when teams run their own comparisons, and that he had never seen anybody say they were using Claude and found another model better.